A deployment of self-hosted Claude Managed Agents is the unit of separation for vault credentials kept in a secret manager. Its server has one identity, and that identity reads everything under the prefix, the name prefix reserved for the server's secrets. Groups that must not be able to reach each other's credentials therefore get a deployment apiece. Every such deployment needs an identity of its own and a prefix or key vault of its own.